Yuki authored a promising add-on to the Model Context Protocol (MCP) and hopes to see it become part of the main specification. She asks whether she can jump straight from prototype to finished.

The MCP extension lifecycle sets the route. An extension starts as Experimental and must pass through Beta. The one exception is a waiver: the Core Maintainers can drop the Beta requirement by a recorded vote. From Beta there are two exits. The extension either becomes Stable, or a Standards Track SEP, a formal proposal, promotes it into the core specification. Becoming Stable does not close the door, since a Stable extension can also be promoted to core later. Without a recorded waiver, Yuki's extension has to go through Beta first.